After fixing a sentence in the instruction file of an invoice-processing bundle, a developer at a freight company uploaded only that file. The helper scripts that parsed shipping rates were then missing from the updated bundle.

The cause lies in how the Claude Skills API versions a custom Agent Skill, an uploaded folder with a `SKILL.md` file plus supporting scripts and resources. A new version is a complete snapshot, not a delta. Nothing is carried over from the previous version, so any file left out of the upload is absent from the new one. The fix is to send the full file set every time, changed or not. The Python SDK's `files_from_dir()` helper uploads the whole directory:

```python
from anthropic.lib import files_from_dir

client = anthropic.Anthropic()

new_version = client.skills.versions.create(
    skill_id="skill_01AbCdEfGhIjKlMnOpQrStUv",
    files=files_from_dir("invoice_skill"),
)
```